**The `budget` argument of `client.beta.sessions.update` (Python SDK)**

`budget` is the keyword argument that replaces the spend cap on a budgeted Claude Managed Agents (beta) session. It takes a `type` of `"limit"` and a `max_list_cost` whose `amount` is a string counting US cents, which makes `"500"` equal to $5. The new cap must be strictly greater than the list cost already consumed. The session that comes back exposes the value under `budget.max_list_cost.amount`.

```python
updated_session = client.beta.sessions.update(
    session.id,
    budget={
        "type": "limit",
        "max_list_cost": {"amount": "500", "currency": "USD"},
    },
)
print(updated_session.budget.max_list_cost.amount)  # 500
```